Some insurance claims sit in "processing" for hours in a claims-intake tool built on Claude Managed Agents. The developer's worker waits for the agent to finish its summary, and on these claims no finished summary comes. A timeout added as a patch only hides the cause.

One cause to check is a refusal, which is a safety classifier declining the request. In Claude Managed Agents, a refusal ends the current turn and the session goes idle, so the agent is no longer working on that claim.

The worker should watch for the `session.status_idle` event, which reports the refusal. If `stop_reason.type` or `stop_details.type` is `refusal`, it should mark the claim as declined and stop waiting. Both fields need checking, because either one can be the only sign. Resubmitting the claim unchanged is a weak fix, since the same request to the same model usually returns another refusal.